Several glob patterns can be written as a YAML list in the frontmatter of a Claude Code rule or skill. Support for the list form came in version 2.1.84 of Claude Code, Anthropic's agentic coding tool, and it covers rules and skills alike. The frontmatter key that takes the list of globs is `paths:`.